Two different questions can leave a tool call waiting in Claude Managed Agents: "what did the tool return?" and "may this call go ahead?" The second arises under `always_ask`, or under `auto` when the server came to no determination, and the application answers by approving or denying the paused call. The first arises with custom tools, and the application answers with the call's result. Results go in `user.custom_tool_result`, and approvals or denials go in `user.tool_confirmation`.